`MEETING_FAIL_MEETING_OVER` (code 6) tells a Zoom Windows Meeting SDK app that the meeting has ended, and the Zoom plugin's troubleshooting guide says to join a different meeting. `MEETING_FAIL_MEETING_NOT_START` (code 7) means the meeting hasn't started, so the app waits for the host to start it. `MEETING_FAIL_MEETING_USER_FULL` (code 9) reports a meeting at capacity; the options are to wait for a slot or use livestream. `MEETING_FAIL_CLIENT_INCOMPATIBLE` (code 10) means the SDK version is incompatible, and the solution is to update the SDK.